**Does a paused request hold up the whole batch?**

No. Imagine a Claude Message Batch of long report-writing requests in which one request pauses before its turn is complete. The batch itself keeps going without pausing, and the developer picks up that turn afterward by resuming it in another batch. Requests get this ability to pause and resume by enabling Resumable Messages, the Claude API beta that uses the `resumption-2026-10-08` header.